**Reviewing a deployment together with its runs**

Three reads on Claude Models on Google Cloud (Anthropic managed) share one IAM check: fetching a deployment, listing deployment runs and fetching one run.

```
GET /v1/deployments/{deployment_id}
GET /v1/deployment_runs
GET /v1/deployment_runs/{deployment_run_id}
```

A person with the Claude Viewer role can make all three calls. It is easy to assume that the run listing depends on `deployments.list`, but the permission checked for each of these routes is `deployments.get`.